Correctly signed and unexpired, a JWT can still be refused by Workload Identity Federation on Claude Platform, because its claims must also fit the federation rule. Start by decoding the token and setting every claim beside the rule's `match` block. A difference in capitalization fails `subject_prefix`, and `audience` is satisfied only when the `aud` value, or one element of an `aud` array, is exactly equal. The response is `401 authentication_error`, and a `sub` mismatch is logged in the authentication history as `match_subject_prefix`.